**Decision guide: where to start with MindMeister and an AI assistant**

The MindMeister MCP server links a MindMeister mind map workspace to an AI assistant such as Claude. After the assistant is authorized, the right starting point depends on what the user already has.

*The ideas are already in a map.* Ask the assistant to search the existing maps and summarize the relevant ones. This brings their content into the current conversation.

*The job follows a known planning method.* Ask for the framework as a map. An authorized assistant can run planning frameworks visually, and MindMeister names SWOT, OKRs, lesson plans, meeting agendas and concept maps as examples, noting that there are more.

*A ready-made workflow would help.* Use one of MindMeister's template skills, which are pre-built workflows that MindMeister offers as a fast way to get started. They cover brainstorming, OKR planning, strategic frameworks, lesson plans and team meetings, among other uses.

The frameworks and the template skills overlap in subject. OKRs and lesson plans appear in both groups, and meetings appear as meeting agendas among the frameworks and as team meetings among the template skills.

For work on maps themselves, the server has eight map tools: `mm_maps_list`, `mm_maps_get`, `mm_maps_create`, `mm_maps_create_from_template`, `mm_maps_duplicate`, `mm_maps_move`, `mm_maps_export` and `mm_maps_delete`. It also has a tool called `mm_changes_apply`.